# Claude at Three Financial Firms: T. Rowe Price, JPMorganChase and Morgan Stanley

Between September and December 2026, Anthropic's Claude enterprise announcements page carried articles about three financial firms. Each article described a different kind of work.

Investment research came first. An article dated Sep 10, 2026 reported that portfolio managers and analysts at T. Rowe Price were working with Claude and Claude Cowork on fundamental research. The same article described a second group at the firm, its developers, who were building investment tools with Claude Code. The T. Rowe Price case therefore pairs two groups of staff with different Anthropic products: Claude and Claude Cowork for the researchers, and Claude Code for the tool builders.

The JPMorganChase article, dated Nov 9, 2026, concerned reach. It reported that JPMorganChase expanded Claude Code to more employees across the firm. Claude Code is the product that the JPMorganChase and T. Rowe Price accounts have in common.

Morgan Stanley's case, dated Dec 18, 2026, centered on agents that the firm created with Anthropic. According to that article, the agents trace information and investigate exceptions, and Morgan Stanley worked with Claude to investigate financial differences and help fund administration. The benefit that the article stated went to finance and fund specialists, who gained more time for work that requires their judgment.

Read in date order, the three reports cover research and tool building at T. Rowe Price, wider access to Claude Code at JPMorganChase, and jointly created agents for finance and fund administration at Morgan Stanley.